**MCP error code `-32022`**

A JSON-RPC error with code `-32022` from a Model Context Protocol (MCP) server means, under SEP-2575 (created 2025-06-18), that the server does not implement the protocol version the client used. The error's `data` object has two members, shown here in TypeScript:

```ts
data: {
  supported: string[];
  requested: string;
};
```

`supported` is the array of version strings the server accepts, and `requested` echoes the version the client asked for. The constant for this code is `UNSUPPORTED_PROTOCOL_VERSION`, and the response type is `UnsupportedProtocolVersionError`. Because the SEP is Final and not updated, confirm details in the current specification.